Slides for a coding bootcamp's lesson on calling Claude through Azure include a table of setup options. The instructor has drafted two data handling rows as settings that anyone can switch on.

Both rows need correcting. Claude in Microsoft Foundry has two data handling arrangements, and each must be requested:

- **Legacy zero data retention (Legacy ZDR)** is available to eligible customers, on request and subject to Anthropic's approval.
- **HIPAA readiness** is the arrangement for organizations that handle protected health information (PHI). Foundry counts as an eligible service only if the organization meets the requirements.

The guide Data handling on Claude in Microsoft Foundry gives the requirements and whom to ask, and anyone with such requirements should read it before sending data. A footnote belongs on the slide as well: Covered Models, including Claude Opus 5.6, require 30-day retention unless you qualify for zero data retention.